Thinking blocks left in place behind a deleted screenshot can make the Claude API answer with a 400 error. If the image from turn 5 is removed, the thinking already recorded after it is invalid, however many turns follow. A computer use application that has no way to use on-demand compaction (in beta) should remove screenshots in groups and drop the invalid blocks too, accepting that Claude loses that reasoning and can spend more output tokens. This behavior applies to models with preserved thinking.